A new operations coordinator at a furniture maker has been given an AI tool for her desk work and can't tell which of her chores it suits. Anthropic's Claude Cowork product guide answers this under the heading "Popular use cases," where it covers what it describes as seven of the most common ways knowledge workers use Claude Cowork. The range runs from research synthesis and meeting prep to inbox triage and catching up after time away.

Every use case has the same four parts: the situation, what to ask Cowork, what comes back, and tips for better results. The examples feature roles such as a finance analyst and an engineering manager, and neither matches her job. The guide says the named roles are illustrative and that the patterns generalize across a wide range of work, so she can pick the closest case and adapt its request.